**Q: One query to list every top-level query and mutation Linear exposes?**

Use a `__schema` introspection query, which asks the Linear GraphQL API to describe its own root fields. The `linear-api` skill in Anthropic's claude-tag-plugins repository gives this one:

```graphql
{ __schema { queryType { fields { name description } } mutationType { fields { name } } } }
```

The `queryType` part returns every root query field with its `name` and `description`. The `mutationType` part returns every root mutation field, by `name` only in this version of the query. Send it as a `POST` to Linear's single endpoint, `https://api.linear.app/graphql`. If what you need is the fields of one particular type instead, the reference uses a `__type(name: "Issue")` query for that.